**Which failed batch requests need editing first**

Some failures in a Claude Message Batch can be sent again unchanged, while others need their body corrected beforehand. Validation errors belong to the second group, and anything else is handled as a server error that can be retried as is. In Python, the two are told apart by checking whether the error type equals `invalid_request_error`:

```python
import anthropic

client = anthropic.Anthropic()

edit_first, resend = [], []
for result in client.messages.batches.results("msgbatch_01HkcTjaV5uDC8jWR4ZsDV8d"):
    outcome = result.result
    if outcome.type != "errored":
        continue
    if outcome.error.error.type == "invalid_request_error":
        edit_first.append(result.custom_id)
    else:
        resend.append(result.custom_id)
```